Every test question that Samir throws at his store's policy bot passes, yet each is a softball like "What is your return window?" He leads a customer care team and wants harder cases.

The Claude Cookbook recipe "Generate synthetic test data for your prompt template" has Claude plan and write test inputs through the Claude API in Python. In its sample run with `claude-sonnet-5-5` on an Acme Corporation support-bot template, the plan said a good question needs information from more than one policy section and has a wrinkle. The aim was to check that the bot reads the policies carefully instead of matching keywords.

The generated customer had bought a blender on clearance about 3 weeks earlier, and its motor smelled of burning. The customer asked for a refund and who pays return shipping. The generated policies said clearance items cannot be returned but keep warranty coverage if defective, so the question touched both sections.